Knowing that Claude declined, or that it hit a custom stop string, is sometimes only half the information a Messages API caller needs. After Claude declines (`stop_reason: "refusal"`), the caller reads the `stop_details` field and retries on a fallback model, unless the request uses Resumable Messages (beta), whose own steps apply to refusals. After Claude emits one of the request's `stop_sequences` (`stop_reason: "stop_sequence"`), the string that ended generation, such as `"END"` from a list of `["END", "STOP"]`, is found in the response field named `stop_sequence`.